**VoiceOver support when typing in Claude Docs**

VoiceOver, the screen reader, has a current limitation in Claude Docs. In Chrome versions 150 to 152, and in Claude Desktop, it doesn't read text as you type in a doc or move through the doc's text. The recommended fix is to use Chrome 153 or later. Safari works for docs as well, so VoiceOver users have two browser options.